Two cofounders of a podcast show-notes service argue about speeding up their Claude API pipeline: one would pay more, the other won't accept worse notes. Four choices bound a latency optimization, and settling them gives the argument a shape.

First, can cost per task go up? The options are no extra cost, up to double today's cost, or no cost limit. Second, how much can quality drop: none, or a drop allowed? Without an eval (the project's quality test), quality can't be checked. Third, which metric matters most: time to last token (TTLT, until the full task is finished) or time to first output (TTFT, until the first text or tool call appears)? Fourth, which requests count: p50 (typical), p90 (slowest 1 in 10) or p99 (slowest 1 in 100)? They can also add a numeric target or name anything off limits.